Claude for PowerPoint helps keep a presentation on-brand from the start of building the deck. On-brand here means matching the user's brand guidelines. Because the slides that Claude generates already follow those guidelines, the brand is part of the deck from its beginning. The product, also called Claude in PowerPoint, does this inside the PowerPoint app.